**Catching SDK failures in one place**

Callers of the Anthropic SDK for TypeScript can catch the SDK's failures in a single place because of a rule in the repository's CLAUDE.md: whatever fails in SDK- or API-specific logic is thrown as `AnthropicError` or a subclass. When the failure is an API failure, the thrown value is an `APIError` or something that extends it. If the error instead arrives as an event in a stream, it carries no status and is thrown as a plain `APIError`.